Deploy is split into three measurements when "The path to an AI-native SDLC," an Anthropic article, looks for bottlenecks. CI is timed from CI triggered to final result, including queue time and reruns, using CI history. Review is timed from pull request (PR) ready for review to required approvals complete, using PR history. Release is timed from PR merged to live in production, using PR history and deployment logs. Maintain, a separate stage, is measured from problem detected to fix live in production, using the incident tracker and deployment logs.